The roadmap for a bike-share company's fleet-rebalancing assistant is due, and the lead developer has two blanks to fill in: whether the hosted agent product is generally available yet, and which clouds offer it.

Claude Managed Agents is in beta, and its beta header is `managed-agents-2026-04-01`. It is offered on four platforms, with beta status on every one:

- Claude API
- Amazon Bedrock
- Claude Platform on AWS
- Claude Models on Google Cloud (Anthropic managed)

She can therefore list four hosting routes on the roadmap, none of them past beta. Supported models include `claude-opus-5-6`, `claude-sonnet-5-6` and `claude-haiku-5-5`. The platforms are not identical: on Amazon Bedrock, some of the security settings are unavailable or have other defaults, which she should check before choosing that route.